**What do I actually get back if I search for a French company with the Contract-Factory plugin? And do I need an ID number, or is the name enough?**

A name is enough. Contract-Factory — Sociétés & SIREN, a plugin on the Claude marketplace, lets you search for a French company either by its name or by its SIREN, the company's identifying number. From there it can return the company's full profile, which covers the legal name, the legal form, the share capital, the registered office, the APE/NAF activity code, the directors, and whether the company is active or struck off. In the French wording of the listing, that last item appears as "état actif/radié". The records are sourced from France's National Business Register (RNE).